A product manager has two frustrations with Claude. He keeps re-uploading the same specs and research documents, and his weekly release summary never follows quite the same sequence of steps. He suspects one feature should solve both.

These are two needs, and the rule is that projects store knowledge while Skills perform tasks. A project is a knowledge hub: it holds reference materials such as specs, meeting notes, and research documents, and Claude draws on them across every conversation within that project. His files belong there.

A Skill encodes how Claude should execute a task, including the specific steps, order of operations, and methodology. That makes it the better choice for a repeatable workflow that should run consistently, like his weekly summary. The two features also combine, because a Skill can reference knowledge stored in a project.